**Q: What are the "honesty flags" in a TextToQuant report?**

They are warnings attached to the graded backtest reports that the TextToQuant plugin returns. The plugin's Claude marketplace listing names three of them: zero fees, missing stops and thin sample. A strategy that you describe in plain English is parsed into rules and tested on real market data, and the report then shows these flags along with its grade. TextToQuant says in its listing that the flags are there "so a result is never over-trusted."